Fixing only the payload argument leaves a raw-bytes request half upgraded. Take a line from a project on the `anthropic` Python SDK 0.x that posts `b"raw payload"` to `/v1/example` using `body=` and `cast_to=httpx.Response`. For 1.x the bytes belong in `content=`, and the response class has to come from `httpx2`, the fork that replaced `httpx` as the SDK's HTTP layer. With both changes applied, the call to `client.post` reads:

```python
client.post("/v1/example", content=b"raw payload", cast_to=httpx2.Response)
```